Usage credits determine what happens past a member's seat allowance in the unified Claude experience (Chat and Cowork unified on Team plans). Tasks that run code or work with files can use more of that allowance than a quick chat. If the organization has turned on usage credits, work beyond the allowance is billed at standard rates, up to any organization-wide spend limit set in Organization settings > Usage. Per-member limits are also available for some organizations.